**The `content_unavailable_reason` field**

`content_unavailable_reason` sits in the `details` of a message returned by `GET /v1/compliance/review/items/{item_id}`, the Claude API's beta Compliance API endpoint for flagged messages. It explains why `details.content` is null, and is itself null when `content` is set. Type `not_captured` means no copy of the message was stored. Type `stored_copy_unavailable` means a copy was stored and can't be returned. The same details include `message_id` and `model`, the model that the call named, which is null when none was recorded.